A communications officer using Claude Desktop with Claude for Government reports that chat works, but her connectors show no icons, artifacts have no preview, and one connector's interactive panel never appears.

These symptoms match blocked traffic to a group of optional hosts. For connector icons, the artifact preview frame, and the interactive widgets that some connectors display, Claude Desktop reaches the hosts listed under Non-essential services in Required egress paths, the app's list of outbound hosts. That group includes `www.claudeusercontent.com` and `www.google.com`.

When this traffic is blocked, the app still runs, without icons, previews, and widgets. To restore them, her network team allows the hosts in the Non-essential services group, using the full list rather than those two names alone.